How many database connections a server's pool may open, and how soon a streaming client sees an event that a different server recorded, are both adjustable in self-hosted Claude Managed Agents with `store.backend: postgres`. Each server's pool stops at 24 connections by default, a ceiling controlled by `store.pool_max_conns`, whose minimum is `4`. Each server also polls for new events in its clients' streamed sessions every `25ms` by default. That period, `store.event_poll_interval`, is roughly the longest that such an event takes to reach the stream.